# The read limits on Claude Code's auto memory index

Claude Code's auto memory has an index file named `MEMORY.md`, which loads at the start of a session. The load is capped at 200 lines or 25KB, whichever comes first. Content beyond that point stays in the file but is dropped every time the index is read, so a session never sees it.

The cap restricts reading, not writing. If Claude adds entries that push `MEMORY.md` past either limit, the write goes through, and Claude Code then returns an error:

```text
Error: this write left the memory index at MEMORY.md at 214 lines, over its 200-line read limit. The write succeeded, but everything past the limit is silently dropped each time the index is loaded — entries at the end are already invisible to readers. Rewrite it to under 140 lines now: keep one line per entry, move detail into topic files, and merge or drop stale entries.
```

Two kinds of content are left out of the measurement. YAML frontmatter and block-level HTML comments are stripped before the index loads, and only what loads counts toward the limits. Versions before v2.1.211 measured the raw file, so frontmatter or comments could set off the error for an index whose loaded content fit.

The error goes to Claude after the write. No banner is printed in the terminal, and the transcript may be the only place a user notices it. A write that brings the file close to a limit without crossing it gets a milder response instead: a reminder to compact the index.